An admin planning follow-up posts after a Claude Code launch has two suggested schedules: post one or two tips per week in `#claude-code`, or choose just five that address what the team is missing. Both work because no message depends on another and the sequence is free. One step is always required, which is filling in any text in square brackets before posting. These rules apply to the twenty-message tips and tricks campaign in the Claude Code communications kit from Anthropic.